**Q: When an MCP server asks my user for input, is the reply just yes or no?**

No, there are three outcomes. In the Model Context Protocol (MCP), elicitation is the feature that lets a server request additional information from a user through the client. Under the 2026-07-28 specification, the response carries an `action` field with one of three values: `"accept"`, `"decline"` or `"cancel"`. Accept means the user approved, decline means the user explicitly refused, and cancel means the user dismissed the request without choosing. Keeping three values lets the server clearly tell these user actions apart. The same three actions apply to both elicitation modes: form mode, which collects structured data against a JSON schema, and URL mode, which directs the user to an external URL.